A fraud check is a non-promptable offering on Claude Platform, where products built on Claude are classified as promptable or non-promptable by what end customers can do. The end customer's only action is to make a purchase, and the result that comes back is "Approved" or "declined". The stated reason for the classification is that both the instructions and the output are limited.